**I have List Sessions working on Claude Platform on AWS and am porting it to Google Cloud. Does the workspace ID stay in the `anthropic-workspace-id` header?**

It moves into the URL. For the beta List Sessions endpoint on Google Cloud (Anthropic managed), the curl request places both the project and the workspace ID in the path and sends no workspace header:

```
https://claude.googleapis.com/v1/projects/$ANTHROPIC_GOOGLE_CLOUD_PROJECT/locations/global/workspaces/$ANTHROPIC_GOOGLE_CLOUD_WORKSPACE_ID/invoke/v1/sessions
```

The request for Claude Platform on AWS does it the other way. Its path is only `/v1/sessions`, and the workspace goes in a header:

```bash
-H "anthropic-workspace-id: $ANTHROPIC_AWS_WORKSPACE_ID"
```

The variable names differ as well: `$ANTHROPIC_AWS_WORKSPACE_ID` on AWS, and `$ANTHROPIC_GOOGLE_CLOUD_WORKSPACE_ID` plus `$ANTHROPIC_GOOGLE_CLOUD_PROJECT` on Google Cloud.